**Q: I'm logged in to Claude Code with my Claude for Teams account. If I also sign in to our company's Claude apps gateway, do I get both?**

No. Claude Code holds a single sign-in at any moment, so signing in through Claude apps gateway, the self-hosted service that routes Claude Code to your organization's model provider, replaces your Claude for Teams login. The same is true for a Claude Enterprise login. One consequence for administrators is that a gateway session doesn't fetch the server-managed settings configured in the claude.ai admin console. Those settings have to come from the gateway's `managed` block, with `forceLoginMethod` and `forceLoginOrgUUID` left out of it.